**Common findings under contractual commitments**

The contractual commitments category of the product-legal plugin's launch review framework, published in Anthropic's anthropics/claude-for-legal repository, tests a launch against customer-facing promises. It lists three common findings:

- A new feature contradicts a restriction in the Terms of Service (ToS).
- A new dependency has implications for an SLA, the service level agreement given to customers.
- A feature that was marketed as "included" is moving to a paid tier.